# Briefing: Microsoft 365 session transcripts in Claude's Compliance API

**What changed.** Anthropic's Claude changelog carries an entry titled "Compliance API transcripts of Microsoft 365 sessions are now generally available." It reports that the Compliance API's local session endpoints have reached general availability for sessions in Claude for Microsoft 365. These endpoints are the part of the Compliance API through which the transcripts of those sessions are available.

**Which applications are covered.** Four Microsoft 365 applications are named in the announcement: Excel, PowerPoint, Word, and Outlook.

**What it allows.** According to the changelog, an organization can build retention and review on its Claude for Microsoft 365 sessions. Retention refers to keeping records of sessions, and review refers to examining them. The announcement places this work alongside Cowork and Claude Code, so sessions in the four Microsoft 365 applications join those two products as material for retention and review.

**How the entry is classified.** The changelog labels the entry with three fields:

| Field | Value |
|---|---|
| Product | Claude |
| Department | Security, Legal |
| Account type | Enterprise |

Enterprise is the only account type on the entry, and Security and Legal are the only two departments. A reader looking for this release in the Claude changelog will find it under those labels.